The Aiven plugin is an entry in the Claude plugin marketplace on claude.com. It lets users deploy managed data services through Aiven. The listing names PostgreSQL (abbreviated pg), Kafka, OpenSearch and ClickHouse, and it adds that other databases, streaming and apps can be deployed as well. The plugin's marketplace page carries an "Add to Claude" link.